Complex changes spanning multiple files, debugging of ambiguous problems, code review across a service and multi-step agentic work share a trait in Anthropic's account: supervision used to be the bottleneck for each of them. In April 2026, Anthropic named a model that it considered well suited to such jobs in Claude Code, on the grounds that it outdid earlier models on long-running tasks. That model was Claude Opus 4.7.